April 22, 2026 was the compliance deadline for a set of children's online safety changes, according to Anthropic's claude-for-legal product-legal currency watch (current as of May 2026). Under them, indefinite retention is prohibited and an information security program is required. Separate consent is needed for disclosure to third parties tied to targeted advertising, and the term "personal information" now takes in biometric identifiers and government IDs. The currency watch attributes these requirements to the COPPA 2025 amendments.